Long query strings can push a link past what Claude Platform's web fetch tool accepts. The cap is 250 characters, and a URL beyond it fails with `url_too_long`. A different problem with the address's form, for example a `file://` scheme or a string that isn't a well-formed URL, falls under invalid input, because schemes other than HTTP and HTTPS are rejected. That case is reported as `invalid_tool_input`.